**Claude for Financial Advisors and investment advice**

Anthropic's Claude for Financial Advisors page states that Claude does not give investment advice. Within this plugin for advisory practices, Claude's part is to pull the information together and draft the analysis so that the advisor can review it. The page addresses advisors directly on where responsibility lies: "The advice and the decision stay with you."